**Scheduled jobs in Claude Tag**

A scheduled job is a Claude Tag routine, or piece of standing work, that you create with a single Slack message stating both the schedule and the work:

```text
@Claude every weekday at 9am, read the open threads in this channel, check the tickets and pull requests linked in them, and post a one-line status per item. Skip anything with a ✅ reaction.
```

Here "a one-line status per item" names the output format, which keeps the recurring posts scannable. Schedules run in UTC, so add a timezone when you adapt the message.